**The `--worktree` flag in Claude Code**

`--worktree` starts a Claude Code CLI session in an isolated git worktree. It can be used alone or followed by a name, and adding `--tmux` launches the session in its own Tmux session:

```
claude --worktree
claude --worktree my_worktree
claude --worktree my_worktree --tmux
```

The Desktop app offers worktrees as well: open the Code tab and check the worktree checkbox.